**Safety assessment committee: part in revising a study**

A safety assessment committee, the group a sponsor picks to review safety information across a development program, can also participate in decisions about whether the conduct of a study should be revised. The FDA Draft Guidance for Industry "Safety Assessment for IND Safety Reporting" says it may do this together with other parties, such as steering committees or data monitoring committees (DMCs). Its examples of revisions are a change to eligibility criteria and a revision of informed consent. Anthropic's anthropics/healthcare repository quotes the guidance in the protocol template of its clinical-trial-protocol skill.